**Why does my image-heavy Claude agent slow down over time?**

*My agent adds a base64 screenshot each turn. I figured older ones weren't sent again, yet requests keep growing and getting slower.*

They are sent again. In multi-turn chats and agentic workflows on the Claude API, every request carries the entire conversation history. A base64 image is embedded in that history, so all of its bytes ride along on each turn, and both request size and latency can climb significantly.

Upload each screenshot to the Files API and reference the `file_id` it returns, using an `image` block with source type `file`. Payloads then stay small however many images pile up. Amazon Bedrock and Claude Models on Google Cloud (Google managed) lack this option, since they accept only base64 sources.